A complete pilot row is the bar an eval runner for a Claude app must clear before the full run, under the claude-api skill's build-eval workflow. The pilot is the runner's first trial execution. Its row counts as complete when `model`, `usage`, the trace file and each guardrail field the user picked are all present and non-trivial. Anything absent or zero there will be absent or zero on all N cases, and it usually cannot be reconstructed once the full run is over. The runner is fixed until one row meets the bar.